A user who doesn't have a document at hand while setting up the commercial-legal plugin from anthropics/claude-for-legal can say "skip for now." The missing item is then marked as a gap in the practice profile, the file that records the team's way of working, and it can be filled at a later time. The other two choices are pasting the contents or sharing a file path. Offering these three options for uploads and seed documents, and waiting for the user's answer, is what the cold-start-interview skill directs Claude to do.